# Worked example: from Claude Opus 4.1 on Google Cloud to Claude Opus 5.6

A team runs a code editing assistant on Claude Opus 4.1 through Claude Models on Google Cloud (Google managed). Its Messages API requests pass through an internal gateway. They force a tool call, set sampling parameters, prefill the assistant turn, and use an earlier version of the text editor tool. This example follows part of the migration to Claude Opus 5.6.

The team begins with what any migration needs. It verifies that its platform offers Claude Opus 5.6, changes the model ID to `claude-opus-5-6`, and updates the gateway and SDK where they must recognize that ID.

Next is the endpoint, which has to be global or multi-region. That step applies on this platform when starting from Claude Opus 4.6, 4.5, or 4.1. On Amazon Bedrock the team would check its endpoint and regional prefix instead, and on Microsoft Foundry it would create a deployment hosted on Anthropic.

Three request settings then change:

- Forced tool use gives way to `auto`, as it would from Claude Opus 5, 4.8, 4.7, 4.6, 4.5, or Claude Sonnet 5.
- Sampling parameters are deleted, a step shared with Claude Opus 4.6 and 4.5.
- The prefilled assistant turn is deleted, a step shared with Claude Opus 4.5.

Two tasks come from starting on Claude Opus 4.1 specifically. The team updates its text editor tool, since it is on an earlier version, and it teaches its response handler to deal with the `model_context_window_exceeded` stop reason.